For publishing the Dev Container Feature that installs the Claude Code CLI, the documented dev container CLI command is:

```bash
devcontainer feature publish -n anthropics/devcontainer-features .
```

This wording comes from the README of anthropics/devcontainer-features on GitHub, under the heading "Building and Testing". It spells the subcommand `feature`, in the singular, while the test command beside it, `devcontainer features test -f claude-code .`, uses the plural `features`.